**Q: Exact Helm command for the sandboxes part of self-hosted Claude Managed Agents on Kubernetes? Anything to carry over from the server install?**

The `cma-sandboxes` chart goes into the namespace `cma`. From the top directory of the extracted release archive, run:

```bash
helm install cma kubernetes/chart --namespace cma -f cma-values.yaml --wait
```

Carry over one line first. Copy `release` from `cma-server-values.yaml` into `cma-values.yaml`, so that both files name the version your images are tagged with:

```yaml
release: 1.2.3
```

Here `1.2.3` stands for your release's version. Without that line, the sandboxes chart refuses `helm upgrade`, as the server chart does.